Of the five metadata message types that run from server to client in Zoom RTMS, only the audio one is listed without the word "Reserved". Values 24 through 27 are reserved for video, share, transcript and chat metadata, under the names `META_DATA_VIDEO`, `META_DATA_SHARE`, `META_DATA_TRANSCRIPT` and `META_DATA_CHAT`. Audio metadata has value 23, which the `RTMS_MESSAGE_TYPE` table in the partner-built Zoom plugin for Claude calls `META_DATA_AUDIO`.